Embedding MeetGeek's meeting intelligence into enterprise systems, automation pipelines and AI-driven products is the use that a Claude marketplace listing describes for a server meant to be self-hosted and operated securely. One requirement comes with it: the user must provide their own MeetGeek API key. The listing, which calls this route reliable, is for the MeetGeek MCP Server.